After setting a workspace's rate limits through Anthropic's Admin API, a script may look in the response for the group's type. On Claude API version `2026-10-21` that script should use `group.type`, and the same holds when it reads rate-limit entries for an organization or for a workspace. The earlier field, `group_type`, was removed from all of these responses in that version.